A QA analyst is about to ask her coding assistant to send helpers through an online shop's code, and her draft request reads "explore everything." She wonders how to phrase it better.

Anthropic's guide gives four tips for invoking Claude Code subagents (isolated Claude instances with their own context windows) in conversation. First, scope tasks clearly: "Explore how payments work" beats "explore everything." Second, request parallelization explicitly when tasks are independent, saying "these can run in parallel" or "work on all three simultaneously." Third, specify what should be returned, whether summaries, specific findings or recommendations, because naming the output format helps Claude deliver it. Fourth, ask for fresh context when unbiased analysis matters, with wording such as "Use a subagent that does not see our previous discussion".